A studio maintains two products on the Claude API: a live sports-commentary companion that must never stall mid-match, and an internal FAQ bot whose owner wants history handled with minimal code. Both have conversations that grow too long.

Compaction, which replaces older turns with a server-written summary, has a beta variant for each.

Compaction on demand is the choice when an application needs to control when compaction occurs, can't pause while a summary is written, or must keep recent turns and their thinking. The commentary companion meets the second condition, so it uses the `compact-2026-09-04` beta header with the top-level `compaction` parameter.

Compaction at a token threshold is the choice when the developer wants the API to manage context inside ordinary requests. That describes the FAQ bot: one parameter sets a trigger, and the API compacts when input tokens reach it. The general recommendation remains on-demand compaction wherever available.